**Q: Hex codes for Forest Canopy in theme-factory?**

The Forest Canopy theme, defined in the theme-factory skill of Anthropic's anthropics/skills GitHub repository, has four colors. Each one comes with a hex code and an assigned role:

- **Forest Green**, `#2d4a2b`, is the primary dark green.
- **Sage**, `#7d8471`, is the muted green accent.
- **Olive**, `#a4ac86`, is the light accent color.
- **Ivory**, `#faf9f6`, is for backgrounds and text.

Sage and Olive are the two accents, one muted and one light, while Ivory is the only color that the theme assigns to backgrounds and text. The values are listed under the "Color Palette" heading of `skills/theme-factory/themes/forest-canopy.md`.